**Showing progress and keeping the result from a tool-using run**

*My command-line assistant uses the Claude API's streaming tool runner in Go. Users should see text as it's produced, and afterwards I need the closing message as a value. How much filtering and bookkeeping does that take?*

Very little. With the Go SDK's beta streaming tool runner, `event.Delta.Text` is empty for any event that isn't a text delta, so the inner loop can print it with no condition around it. After both loops finish, `runner.LastMessage()` returns the last message.

```go
for events, err := range runner.AllStreaming(ctx) {
    if err != nil { log.Fatal(err) }
    for event, err := range events {
        if err != nil { log.Fatal(err) }
        fmt.Print(event.Delta.Text) // empty unless the event is a text delta
    }
}
message := runner.LastMessage()
```

The `runner` comes from `client.Beta.Messages.NewToolRunnerStreaming`.